Claude Cowork is meant for people whose job is non-technical knowledge work, according to Austin Lau, growth marketing lead at Anthropic. He lists emails, decks, spreadsheets, docs, meetings and requests to pull together a summary as that kind of work. Lau says a user does not need to know how to code, and does not need to know what an "agent" is or how to build one.